**Headers of Get Skill Version**

Get Skill Version (`GET /v1/skills/{skill_id}/versions/{version}`) in the Claude API's beta Skills API defines three request headers, and all three are optional. `anthropic-version` is a string. `anthropic-beta` is an array of AnthropicBeta values. `anthropic-workspace-id` is also a string. Example requests set the first of them like this:

```
-H 'anthropic-version: 2026-10-21'
```